Which secret should the signup worker hold? A property-management software company is adding a step that registers each new landlord business with Anthropic, so that its Claude API requests are attributed to it. The developer assumes that anything administrative wants the `sk-ant-admin` key.

Registration uses user profiles, a separate API from the Admin API. On the Claude API, the `/v1/user_profiles` endpoints don't take an Admin API key. They accept a Developer API key or a token with the `workspace:developer` scope, and the credential must come from a person or service account with the developer role or higher. A service account with the developer role suits an unattended worker.

With such a credential on the client, the Python SDK call is:

```python
profile = client.user_profiles.create(
    name="Example Corp",
    external_user_details={"reference_id": "cust-123"},
)
```